Zoom RTMS webhooks identify the stream's context differently by product: `meeting_uuid` for meetings and webinars, `session_id` for Video SDK. One expression covers both cases:

```javascript
const idValue = webhookPayload.meeting_uuid || webhookPayload.session_id;
```

The same payload also provides `server_urls` and `rtms_stream_id`. This approach appears in the Zoom plugin's low-level RTMS connection example in Anthropic's knowledge-work-plugins repository, a Node.js function named `connectRTMS` that requires the `ws` and `crypto` modules.